**Q: I'm new on an in-house team and mornings are chaos. What does the daily briefing in Anthropic's Legal Productivity Plugin actually tell me?**

The command is `/brief daily`, a morning brief of legal-relevant items:

```
/brief daily
```

It summarizes four kinds of things: contract requests that came in overnight, compliance questions, upcoming deadlines, and calendar items that need legal prep. The plugin's example workflow has you run it at the start of the morning, read the summary, and then prioritize your day by urgency and deadlines. It is one of three modes of `/brief`; the other two are `/brief topic [query]` for research on a specific legal question and `/brief incident` for a developing situation.